# Design Note: Running a Refactor and a Deployment in Claude Code

**Task.** A developer wants Claude Code to survey a large codebase, refactor one module and then deploy it from a local terminal session. Each stage carries a different concern, so each uses a different feature.

**Survey: use a subagent.** Reading many files would fill the main context window. A subagent works in a context window of its own, its tool calls stay out of the main context, and Claude gets a summary when it finishes. An ordinary subagent starts fresh. If the survey depends on what has already been discussed, a fork fits better, because a fork starts with a copy of the conversation so far.

**Approach: use Plan mode.** A permission mode sets what Claude can do without asking. In Plan, Claude explores and proposes a plan before beginning the work, which gives the developer something to review.

**Refactor: use Accept edits mode.** Here Claude edits files and runs common filesystem commands like `mkdir` with no prompt. Because this is not a cloud session, Claude still asks before other commands that aren't read-only. Checkpoints, the snapshots of files Claude edits, make the edits restorable, apart from symlinked and hard-linked files.

**Deployment: use Manual mode.** Checkpoints give no protection at this stage. Actions on remote systems, including databases, APIs and deployments, can't be checkpointed, and the controls for them are the permission mode and permission rules. Manual makes Claude ask before file edits and shell commands, so the developer is asked before the deployment command runs.